Copying a cited text block into a user turn, for instance when quoting earlier output in a new prompt, can break a Claude API request. Under API version `2026-10-21` the result is a 400 validation error, which retrying does not clear. To find the cause, go through the `user` messages and look at each `text` block: the rejected pattern is a block with non-empty `citations`.